In a shared cluster at a university, a network administrator wants the pod that links Claude to two library catalog servers to have tightly limited outbound traffic. He has started drafting egress rules by hand.

The Helm chart for MCP Tunnels (private beta), which connects Claude to MCP servers in a private network, has an optional NetworkPolicy that restricts the tunnel pod's egress at the network level. He turns it on in the values file:

```yaml
networkPolicy:
  enabled: true
```

Next he fills in `networkPolicy.mcpServers` with pod label selectors or CIDR ranges that identify the upstream MCP servers; the chart's values file includes an example. He does not have to write rules for cloudflared, Cloudflare's tunnel agent, because the policy already contains egress rules that let it reach Cloudflare's edge. One condition applies: the cluster's CNI (its container networking plugin) must support NetworkPolicy.